**The `/model` picker and other versions of a pinned model**

Claude Code's `/model` picker, on Amazon Bedrock and Google Cloud's Agent Platform, can list versions older than the one pinned with an `ANTHROPIC_DEFAULT_*_MODEL` variable. With `us.anthropic.claude-opus-4-8` pinned on Bedrock, users on Claude Code v2.1.345 or later can also choose **Opus 4.7** or **Opus 4.6 (1M context)**. Some of these older versions may not be enabled with the provider. Newer versions of the pinned model are hidden by default, except when the session is using that version or started on it.